**How the Anthropic SDK chooses a credential**

A workload that calls the Claude API can have several credentials available at once, so the Anthropic SDK checks sources in a fixed order and uses the first one that yields a credential. There are five tiers:

1. Arguments passed to the client constructor.
2. The `ANTHROPIC_API_KEY` or `ANTHROPIC_AUTH_TOKEN` environment variable.
3. A profile named explicitly in `ANTHROPIC_PROFILE`.
4. The federation environment variables.
5. The implicit active profile.

The fourth tier belongs to Workload Identity Federation (WIF), the feature in which a workload presents a signed JWT from its own identity provider and receives a short-lived Anthropic access token in return. Its variables include `ANTHROPIC_FEDERATION_RULE_ID` and `ANTHROPIC_IDENTITY_TOKEN_FILE`.

This order has a consequence for teams adopting WIF. `ANTHROPIC_API_KEY` ranks above the federation tiers, so a client constructed with no arguments will pick a leftover key over a complete federation configuration, and it does so silently. A workload moving to federation therefore needs the variable unset in every place it runs: the container environment, the CI secrets, and shell profiles.

To see which source was chosen, use the CLI:

```bash
ant auth status
```

The command reports the credential source that won. Run it from inside the workload, where the environment variables in question are actually set. The SDK's debug logs are an alternative way to check whether the API key or federation is in use.